An employment lawyer at a growing software company learns that the first overseas hire has been approved. She has heard that the employment-legal plugin in Anthropic's claude-for-legal GitHub repository has a planning framework for hiring abroad, and she wants to know how to call it up.

The framework is the international-expansion skill, and she does not call it herself. Its front matter marks it as a reference:

```yaml
name: international-expansion
user-invocable: false
```

Two commands load it: /expansion-kickoff and /expansion-update. Once loaded, it supplies an implementation-planning framework for international hiring. That covers framing the choice between an EOR (employer of record) and an entity, cross-functional triggers for tax, finance and HR, structured briefing requests for outside counsel, and a persistent gap tracker. It assumes that the expansion is already decided and does not weigh whether to expand.